Three roles are open on a recruiter's desk, and the founder asks whether to fill them all at once or space them out. The recruiter wants to see how someone might argue the case.

The sample report `hiring_decision.md` in anthropics/claude-cookbooks argues it for the fictional TechStart Inc, which is weighing three senior backend engineers. It recommends conditional approval, using staggered hiring with milestone-based gates to manage risk. Staggering here means hiring one engineer per month over three months.

The report scores this option 9/10 and calls it the "Best risk-adjusted approach". Its reasons, in made-up figures, are that one-time costs spread to $43K per month and that the initial rise in burn (monthly spending) is $22K per month rather than $65K. It also rates integration quality as higher and the risk profile as lower. The recommendation applies to that invented company's finances.